**Which endpoint and header do I need for `status: "running"` tool results and the wait tool on the Claude API?**

Use the regular one, `client.messages.create`, with no beta header. Async tools, which let your application answer a slow tool call right away and send its result later, need neither `client.beta.messages.create` nor a header of their own.

The beta call comes in only when you pair async tools with some other feature that is in beta. Server-side `fallbacks` is an example. In that case, call `client.beta.messages.create` and send the beta header that belongs to that feature. The header is there for `fallbacks`, or whichever beta feature you added, and async tools add nothing to it.